**Q: What documents should I pull before writing the adverse event subsections in the clinical-trial-protocol skill's FDA template?**

Gather the materials that describe your study intervention, meaning the drug, biologic or device being tested. FDA-Clinical-Protocol-Template.md, part of the clinical-trial-protocol skill in Anthropic's anthropics/healthcare repository, tells authors of Section 8.3 (Adverse Events and Serious Adverse Events) to consider the intervention's risks and to review and reference the applicable sources of information. It names the IB (Investigator's Brochure), the package insert, device labeling, the literature, and other sources that describe the study intervention. The instruction covers both reviewing these materials and referencing them.